Deleting a Claude Tag Bundle in claude.ai that a channel rule applies to channels by name takes an organization owner; a Claude Tag admin can't do it. Apart from that case, creating, editing, and deleting Bundles in claude.ai is open to both organization owners and Claude Tag admins. Limited changes to some Bundles are also possible for two further roles, channel managers and on-call members.